**Archiving a session thread from the shell (Claude API)**

To archive a Managed Agents session thread from a terminal against Anthropic's own API host, set `SESSION_ID`, `THREAD_ID` and `ANTHROPIC_API_KEY`, then send an empty `POST` with four headers: a zero content length, the API version, the Managed Agents beta flag and a bearer token.

```bash
curl https://api.anthropic.com/v1/sessions/$SESSION_ID/threads/$THREAD_ID/archive \
    -X POST \
    -H 'Content-Length: 0' \
    -H 'anthropic-version: 2026-10-21' \
    -H 'anthropic-beta: managed-agents-2026-04-01' \
    -H "Authorization: Bearer $ANTHROPIC_API_KEY"
```

The command calls the Claude API's beta endpoint Archive Session Thread.